**After `helm upgrade` to switch self-hosted Managed Agents to our gateway, the new server pod won't start. I was going to add the key afterwards. Is the order important?**

It is. A new self-hosted Claude Managed Agents server pod doesn't start while the `cma-server-upstream` Secret lacks the gateway key, so add it before `helm install` or `helm upgrade`. With `earlierNames: true` in your server values file, that Secret has another name.

Store the key under the name given by `env` in `inference.credentials`. For `env: { var: LLM_GATEWAY_KEY }`, that is `LLM_GATEWAY_KEY`, and the server chart passes the variable to the servers. Use capital letters, digits and underscores. The chart refuses names that it or the server uses for something else, such as `HTTPS_PROXY`.